**My Admin API wrapper hardcodes `https://api.anthropic.com/v1/organizations` as the prefix. Will that cover all the sensitive actions?**

It covers all but one. Sensitive actions are the Admin API requests that can change access, weaken protections or move data in a Claude Console organization, and their paths sit under that prefix, apart from this request:

```
POST /v1/user_profiles/{user_profile_id}/providers/google/data_controls
```

It sets the encryption keys or buckets for Claude Models on Google Cloud (Google managed) for a single user profile. Your wrapper has to handle its credential differently as well. The access token for this call needs the `user:developer` or `workspace:developer` scope instead of the `org:admin` scope that the other sensitive actions use.